Four colleagues in different roles want a short profile of the same software company. One is weighing the stock, one is working on a deal, one is deciding whether their own firm should buy the company, and one has a sales meeting there next week. The S&P Global tear-sheet skill, published in the anthropics/financial-services GitHub repository, treats these as four audiences and generates a Word profile specific to each.

Equity Research is for buy-side and sell-side analysts evaluating an investment. IB / M&A serves bankers profiling a company in a transaction context. Corp Dev, short for corporate development, is meant for internal strategic teams evaluating an acquisition target. Sales / BD, meaning sales and business development, is for commercial teams preparing for a client meeting. Each request is matched to one of the four types, and if the user names none, the skill tells Claude to ask.